**How to Connect an AI Pipeline to RTMS and Store a Zoom Transcript**

These steps follow the AI Integration guide in the Zoom plugin, a partner-built plugin in Anthropic's knowledge-work-plugins repository. RTMS is the route that gives an application real-time access to a Zoom meeting's media.

**Step 1: Check the prerequisites.** The guide requires RTMS access or the Meeting SDK (Linux), an AI/ML service (OpenAI, Azure or custom), and real-time processing infrastructure. The steps below take the RTMS route.

**Step 2: Configure the app.** Set up an RTMS app in the Marketplace and enable three streams: audio, video and transcript.

**Step 3: Handle the webhook.** Connection details arrive by webhook. The example handler looks for the event `meeting.rtms_started`, takes `server_urls`, `stream_id` and `signature` out of `req.body.payload`, and connects the AI pipeline to the first server URL. It answers with HTTP 200.

```javascript
app.post('/webhook', (req, res) => {
  if (req.body.event === 'meeting.rtms_started') {
    const { server_urls, stream_id, signature } = req.body.payload;

    // Start AI processing pipeline
    aiPipeline.connect({
      url: server_urls[0],
      streamId: stream_id,
      signature: signature
    });
  }
  res.status(200).send();
});
```

**Step 4: Collect the transcript.** To use Zoom's built-in transcript as RTMS delivers it, listen for `transcript` events. Each event carries `text`, `speaker_id` and `is_final`. The example appends a segment under its speaker only when `is_final` is true, so segments that are not final never reach the store.

```javascript
rtmsClient.on('transcript', (data) => {
  const { text, speaker_id, is_final } = data;
  if (is_final) {
    transcriptStore.append(speaker_id, text);
  }
});
```